**Q: My main Claude Code conversation runs Fable. Which model does the built-in Explore subagent use? I figured it just inherits mine.**

It depends on your provider. When the parent conversation runs Fable, the built-in Explore subagent runs on Opus in three cases:

- You use a Claude subscription
- You use an Anthropic Console account
- You use an LLM gateway reached through `ANTHROPIC_BASE_URL`

On other providers, Explore runs on Fable, matching the parent conversation. Claude Platform on AWS belongs to this second group even though it calls the Anthropic API, so a Fable conversation there gets a Fable Explore subagent. Subagents themselves are available on every provider, and this model choice is the provider-specific difference.